# Before and after: refactoring a Java type into a structured outputs schema

A developer wants Claude to return a list of novels as typed data through the Claude Java SDK. In structured outputs, a JSON schema describes the response, and the Java SDK derives that schema from a class.

**Before.** The first draft has two problems:

```java
class NovelFinder {
    class BookList {              // non-static inner class
        public List<String> books;
    }

    void run() {
        List<String> books;       // local variable
    }
}
```

The inner `BookList` fails on the return trip: the SDK deserializes JSON with Jackson Databind (`com.fasterxml.jackson.databind`), which can't instantiate non-static inner classes. The local variable is no alternative. Java keeps generic types for fields in class metadata but erases them in other scopes, so a `List<Book>` field can yield a schema while a `List<Book>` local cannot.

**After.** The list stays in a field, and the class becomes `static` (a top-level class also works):

```java
import com.anthropic.core.JsonSchemaLocalValidation;
// ...

static class BookList {
    public List<String> books;
}

void main() {
    StructuredMessageCreateParams<BookList> createParams = MessageCreateParams.builder()
        .model(Model.CLAUDE_OPUS_5_6)
        .maxTokens(2048)
        .outputConfig(BookList.class, JsonSchemaLocalValidation.NO)
        .addUserMessage("List some famous late twentieth century novels.")
        .build();
}
```

The `outputConfig(Class<T>)` method generates the schema automatically to fit the supported JSON Schema subset and runs a validation check on it. Here the second argument turns that local check off, an option meant for compatibility issues.

**Model choice.** The request uses claude-opus-5-6. The other 5-series models with structured outputs support are claude-opus-5-5, claude-opus-5, claude-sonnet-5-6, claude-sonnet-5-5, claude-sonnet-5, claude-haiku-5-5, claude-fable-5-2, claude-fable-5-1, claude-fable-5, claude-mythos-5-2, claude-mythos-5-1 and claude-mythos-5, and claude-mythos-preview is supported too.